**`programs` on a `BetaUserProfile`**

`programs` reports a user profile's standing in each Anthropic program. A user profile is the Claude API's beta record of an entity that a platform serves. The object has `cyber` for the Cyber Verification Program and `efs` for Enterprise Frontier Safeguards. It is present when the request sends no user-profiles beta header. Under `user-profiles-2026-09-04` and earlier beta headers it is absent, and those headers serve `trust_grants` in its place.

```json
{
  "programs": {
    "cyber": null,
    "efs": null
  }
}
```